An agent workflow operates like a manufacturing assembly line, according to Anthropic's article "Common workflow patterns for AI agents—and when to use them". At each station a skilled worker makes decisions about their specific tasks, yet the overall flow was designed ahead of time. That holds even when individual steps involve dynamic decisions such as routing or retries.